When a request to enable a workload identity federation rule for a workspace fails with HTTP 403, read `error.details.error_code` in the response body to see whether a specific code was given. For Add Federation Rule Workspace, a beta endpoint of the Claude API, the specific code paired with status 403 is `sandbox_egress_restricted`. Error handling should also allow for the general HTTP errors that any Claude API method can return.